What could go wrong if a subtitle-timing agent sees the whole media server? A post-production engineer mounted the entire project drive into the container and launched the process under an administrator account, although the agent only adjusts files in a single subtitles folder.

Quite a lot could go wrong, because in a self-hosted sandbox on Claude Managed Agents (beta), tools carry whatever permissions the developer's process has. An administrator process with the full drive mounted gives every tool call that same reach. Anthropic's security boundary stops at the sandbox, so the limits inside it are his to set.

Two changes shrink the blast radius, meaning how much a bad tool execution can touch. Run the process as a least-privilege user, and mount only the directories the tools require: here, the subtitles folder alone.